On launch day for a media company's security digest, the event store is empty for one control, although Anthropic's results show an attestation that is due for review. The developer wants to know what tonight's and tomorrow's runs should report.

A two-run example of the Claude Compliance API's daily Security posture check matches this. On run 1, the first run for the organization, `oauth_conditional_access` has no stored Activity Feed activity, and the endpoint returns an `attestation` with `state` `review_due`. That is decision-table row 10, Look into. Because it is the first run, the developer stores a placeholder, a stand-in for the missing activity, at once and with no review.

On run 2 the response is the same. The placeholder reads as an `attested` activity at that `attested_at`, so the control fits row 5, Expected: the attestation is not in effect. He acts once on `review_due`.